Diners describe a dish, and a restaurant app built on the Claude API suggests drinks. The prompt says to offer "at least three pairings". In testing, many sensible answers with exactly three pairings are marked wrong, because the scoring code reads `count > 3`.

This is a mismatch between the prompt and the grader, the function that turns an output into a score. It can occur in any kind of grader: exact match, unit test, end-state check or LLM judge. A grader that demands strictly more than X when the prompt says "at least X" penalises models that follow instructions, so the fix here is `count >= 3`. The drift also shows up as a grader that ignores part of the request. If the prompt asked the model to explain how many bottles a party needs, a grader checking only the number would skip the requested explanation.